**I've heard you can call Zoom user endpoints without knowing the user's ID. True?**

True, for the user that the token belongs to. The zoom-oauth skill in the partner-built Zoom plugin (anthropics/knowledge-work-plugins) describes this under "Me Context": replacing `userID` with `me` in the path targets the user associated with the access token. It lists three endpoints. `/v2/users/me` accepts GET and PATCH, `/v2/users/me/token` accepts GET, and `/v2/users/me/meetings` accepts GET and POST. The skill's own example call uses the first of them:

```bash
GET https://api.zoom.us/v2/users/me

Headers:
Authorization: Bearer {ACCESS_TOKEN}
```